The research run has finished, and a startup founder wants a readable file to send to her co-founder rather than raw data. In Research Only mode, the clinical-trial-protocol skill in Anthropic's anthropics/healthcare GitHub repository produces exactly such a file. After Step 1 (clinical research and FDA guidance) completes successfully, the skill has Claude read two waypoint files, which are the saved working files of the workflow. `waypoints/intervention_metadata.json` supplies the intervention details, and `waypoints/01_clinical_research_summary.json` supplies the research findings. Claude then creates a formatted markdown summary from them and writes it to `waypoints/research_summary.md`. The completion message points to it with the line "Research Summary Generated: waypoints/research_summary.md", so the founder knows which file to open.